**The resumption token is possible, not promised**

A resumption token is the value that Resumable Messages (Claude API, beta) returns so that a later request can continue a paused turn. The API can issue one when a response stops at `max_tokens`, when it stops at the server timeout, or when it stops with `pause_turn`. Applications should not assume that a token always arrives. The feature is intended for long responses, and a short response might come back without one.